When the same feedback synthesis runs each quarter in Claude Cowork, it helps to have the feedback sources, the instructions and Claude's memory stay connected to the work. A product manager who produces a quarterly Voice of Customer brief gets that continuity by taking the working folder that holds the feedback files and creating a project from it.